**Troubleshooting: a Java Managed Agents stream loop exits before the work is done**

*Symptom.* A Java program streams events from a Claude Managed Agents session through the `client.beta()` API of the Anthropic SDK. The loop ends while the task is unfinished, or while a tool call is still waiting.

*Cause 1: breaking on every idle event.* An idle status event carries a stop reason. When that reason is `requires_action`, the session is waiting for something from the client and has not finished. One such wait is a tool call with `always_ask` permission, or `auto` permission without a determination, which stays paused until the client sends a user tool confirmation event. Leave the loop only for the other stop reasons.

*Cause 2: breaking on an error event.* Work can remain open after `isSessionError()` is true. Report the error and continue reading. The status that calls for an unconditional exit is terminated.

*Fix.* Each event kind has an `isX()` test, and accessors such as `asSessionStatusIdle()` return the typed event, which is how the stop reason is reached:

```java
for (var event : stream) {
    if (event.isSessionStatusIdle()) {
        if (!event.asSessionStatusIdle().stopReason().isRequiresAction()) break;
    } else if (event.isSessionError()) {
        System.out.println("\n[Error]");
    } else if (event.isSessionStatusTerminated()) {
        break;
    }
}
```

The same loop also needs branches for `isAgentToolUse()` and `isAgentMcpToolUse()`, which answer paused calls, and for `isAgentMessage()`, which handles the agent's text. Without the two tool branches, the loop keeps streaming through `requires_action` but never sends the confirmation that the session is waiting for.